**How to keep unattended Claude Code jobs running after upgrading to 2.1.325**

Several changes in Claude Code 2.1.325 can make a job stop and wait for a person. These steps cover scheduled tasks, `/loop` runs and a supervised `claude remote-control` process.

1. **Allow the skills that the job runs.** Scheduled tasks and `/loop` now ask before they run a skill that declares `allowed-tools` or hooks. For each such skill, add an entry of the form `Skill(name)` to `permissions.allow`, and the skill will run unattended.

2. **Name any outside repositories on the command line.** Read-only git commands now ask first when the repository is neither the project's own nor one that you trusted. Pass the repository with `--add-dir` to avoid the prompt. Listing it in the `additionalDirectories` setting does not have that effect.

3. **Check tasks that depended on "Always allow".** In Desktop, IDE and SDK hosts, a rule alone is now offered only when saving it would allow the same command again. A scheduled task that relied on such a rule can now wait for you.

4. **Tell your service manager about the exit statuses.** When `claude remote-control` stops by itself, it exits with status 4, although single-session runs still exit 0. When it can't register, it exits with status 69. These statuses were introduced so that a service manager can start the process again.